**Two copies of `@anthropic-ai/sdk` after upgrading to v1. What happened?**

I moved our TypeScript project to `@anthropic-ai/sdk` 1.0.0 for Claude API version `2026-10-21` and left `@anthropic-ai/vertex-sdk` alone. Now an older copy of the core SDK is installed too.

**Answer:** Your older `@anthropic-ai/vertex-sdk` needs a version of `@anthropic-ai/sdk` below 1, so the package manager installed a second, older copy for it. The same applies to five packages:

- `@anthropic-ai/bedrock-sdk`
- `@anthropic-ai/vertex-sdk`
- `@anthropic-ai/foundry-sdk`
- `@anthropic-ai/aws-sdk`
- `@anthropic-ai/google-cloud-sdk`

For each one, v1 depends on v1 of `@anthropic-ai/sdk`, while pre-v1 releases depend on a core version under 1. Move any of them that you use to v1 in the same upgrade as the core package.